A study physician once rewrote half a protocol because the primary endpoint changed after the document was finished. This time he wants the endpoint challenged before any drafting begins.

When using Claude's Clinical Trial Protocol skill, he can build that checkpoint into the prompt. After the request for a draft, he adds:

```
Our planned primary endpoint is [endpoint]. Before you draft, check it against similar trials and FDA guidance. List any risks and alternatives, and cite your sources. Then wait for me to confirm the endpoint and sample size assumptions.
```

Claude can then compare the endpoint with similar trials and FDA guidance and list risks and alternatives. The last sentence asks Claude to pause at that point. Once the physician confirms the endpoint and the sample size assumptions, Claude can draft the protocol using his company's template. A biostatistician should still confirm the sample size.